**Q: First time handling `workflow_run.status_ended` in Claude Managed Agents. What should my Python handler look at to learn how the run went?**

Start with `result.type`. For a dynamic workflow run in Managed Agents (beta):

```python
kind = event["result"]["type"]
if kind == "completed":
    label = "finished"
elif kind == "stopped":
    label = "stopped"
elif kind == "error":
    label = "could not finish"
else:
    label = "ended some other way"
```

`completed` means the workflow finished, which is no evidence that the work passed. `stopped` means either that the agent stopped the run or that the session was archived, and the event doesn't say which. `error` means the run couldn't finish. Keep the `else` branch, because the set of values can grow, and an unknown one still marks a run that ended.